**Architecture decision record: standing multiagent fan-out on the Claude API**

*Context.* Our Python agent on `claude-opus-5-6` needs a session state in which substantive tasks are split among parallel subagents without the user requesting it each time. The Claude API has no parameter for this. Anthropic's orchestration mode example assembles the behavior from documented pieces, and we adopt that design.

*Decision 1: effort.* Every request runs at the effort level `xhigh`, set at the top level of the request. That placement needs no beta header. We will not search for something stronger than the documented effort values, because no hidden level exists above them.

*Decision 2: signaling the state.* A mid-conversation system message, which is a system message placed partway through the conversation, tells the model that the mode is active, and another one announces the exit. The top-level `system` field is never edited, which keeps the cached prefix intact across switches.

*Decision 3: consent.* The description of the orchestration tool, named Workflow, grants standing consent: while the mode is on, the model should author and run a workflow for each substantive task without asking first.

*Decision 4: subagent tools.* Subagents deliver results by calling a `report_findings` tool, so we receive structured JSON rather than prose. For shell access we use the Anthropic-defined `bash_20250124` tool, which we run locally.

*Consequences.* The design works only on models and platforms that support mid-conversation system messages, so support must be confirmed before any change of model or platform. Token usage also multiplies, since one request can spawn many subagent conversations, and we restrict the mode to work worth that cost.